Claude Duet, which runs on Claude Opus 5.5 during its research preview, checks your accounts at set intervals. Because of that schedule, something urgent can arrive between one check and the next. Claude Duet can also make mistakes, such as misreading a thread or misjudging what's urgent. Review its drafts and approval requests before you confirm them.